`mcpServers` is an object in Claude Code's `claude plugin list --json` output that holds a plugin's MCP server definitions. It appears when a marketplace-installed plugin has any. Alongside it is `mcpServerNamespace`, a string giving the `<plugin-name>` part of each server name in the form `plugin:<plugin-name>:<server-name>`. That second field requires Claude Code v2.1.335 or later.

```bash
claude plugin list --json
```